**So in a multi-clip UGC video, the opening frame of each clip is what really counts?**

Yes, that is the position of the QuickDesign skill, a community plugin in anthropics/claude-plugins-community, in its reference on first-frame composition. In a multi-segment UGC video, the cut is the moment the viewer looks somewhere new, and the eye snaps to wherever frame 1 of the following segment lands. That frame becomes the new shot. The reference puts it this way: "What matters is where each segment STARTS visually". For this reason QuickDesign has each Seedance R2V (reference-to-video) segment prompt specify the starting composition.